Document-Isolation-Policy is an HTTP header that can enable SharedArrayBuffer, the JavaScript shared-memory API, for the Zoom Meeting SDK for Web. The Zoom plugin in Anthropic's knowledge-work-plugins repository shows two possible values, of which the server sends one:

```
Document-Isolation-Policy: isolate-and-require-corp
# OR
Document-Isolation-Policy: isolate-and-credentialless
```

The method allows a page to embed third-party iframes, videos and payment gateways. It works only on desktop Chrome/Edge 137+.